Kwame, an IT administrator at a logistics firm, has been asked to supply practice Zoom identities for a new internal tool. He would rather script them than add each one by hand.

The Zoom plugin's testing guide in Anthropic's knowledge-work-plugins repository shows how to create test users programmatically. This requires an admin account, which Kwame has. He sends a POST to `https://api.zoom.us/v2/users` with an access token in an `Authorization: Bearer` header:

```javascript
const response = await axios.post(
  'https://api.zoom.us/v2/users',
  {
    action: 'create',
    user_info: {
      email: 'testuser+1@yourcompany.com',  // Use + alias
      type: 1,  // Basic user
      first_name: 'Test',
      last_name: 'User'
    }
  },
  { headers: { 'Authorization': `Bearer ${accessToken}` }}
);
```

The body has two parts. `action` is set to `'create'`, and `user_info` carries `email`, `type`, `first_name` and `last_name`. A `type` of 1 makes a Basic user. The address and names above are examples that Kwame replaces for each user.